**Fallback credit: rules for the retry that redeems it**

Fallback credit on Claude Platform is redeemed by sending a credit token with your own retry of a refused request. Such a retry must go to a permitted fallback model of the model that you originally requested, and the `fallbacks` field has to be removed. Earlier `thinking` and `redacted_thinking` blocks are sent unchanged, because removing them fails the token's match. Any other edit is limited to what the rules for fields that must match allow.